A winery's developer is listing the cloud resources for an internal harvest-planning assistant and has written "Anthropic hosts storage, we supply encryption" on the whiteboard. The requirements run the other way.

Enterprise Frontier Safeguards (EFS), in beta on Claude Platform on AWS, needs a storage bucket that belongs to you. The encryption key is where you have a choice. A workspace with no key of yours attached uses an Anthropic-managed key. The alternative is a customer-managed key, which you create in AWS KMS, register with Anthropic, and select under **Encryption key** on the workspace's Data retention page in the Claude Console.

The winery can therefore launch with a bucket alone. If it prefers its own key, it should first read the limitations of customer-managed keys, because attaching one is permanent and also turns off some features.